**Why removing the direct-registration setting isn't enough**

A Claude Code self-hosted runner that registered directly with Anthropic goes on holding tokens that work without the proxy for as long as it is running. Deleting the flag or environment variable that caused direct registration therefore does only half of the job. The runner also has to be replaced, and both steps together return it to registering through the self-hosted Agent Proxy.